In PaidSync.ai's Google Ads and Meta Ads Skills plugin for Claude, ads-results-recap is the skill that writes results recaps. A recap can cover a week, a month or any other period, and it draws across exports from Google Ads, Microsoft, Meta, LinkedIn and GA4. The marketplace listing names the owner, a boss or a client as its readers and gives "how did we do" and "weekly report" as example prompts.